"AI Fluency for pK–12 educators" is a Claude Academy course for educators and staff who work with students in pK–12 settings. It builds practical skills for collaborating with AI through the 4D Framework, whose four competencies are Delegation, Description, Discernment and Diligence. The course takes a human-centered approach and explores how the framework applies to common tasks in education. Its goal is for participants to support student learning while they stay true to their mission and values.